Callable Python functions are the form in which tools appear to Claude under programmatic tool calling on the Claude API, available on models such as Claude Sonnet 5.5 and Claude Opus 5.5 with code execution version `code_execution_20260120` or later. The approach works because Claude is trained on large amounts of code and can apply that strength to tool use. Composition becomes simple: a chain of calls, a loop or a conditional is written as normal Python control flow rather than spread across a series of model round trips.